Claude Opus 5.6, Claude Sonnet 5.6, Claude Fable 5.2 and Claude Mythos 5.2 enforce the history-editing rule associated with thinking block binding for every account. The enforcement is distinct from the thinking block-binding controls, `thinking.block_binding` and `input_transformations`, which are a beta enabled by `thinking-binding-controls-2026-08-01` on the Claude API, Claude Platform on AWS, Amazon Bedrock and Vertex AI and are unconfirmed on Microsoft Foundry.